The sole marketer at a bike shop runs ads on several platforms and is tired of logging into each one to set up nearly the same spring promotion. Reading results in one place is only half of what he wants; he also wants to make changes there. Most data platforms stop at reading campaign data, according to Anthropic's case study, but Supermetrics built write actions into its Claude connector. By talking with Claude, he can create and edit campaigns on Google Ads, Meta, Microsoft Advertising, TikTok, LinkedIn and Snapchat. One condition always applies: a human must approve before anything goes live, so the promotion does not start running until a person says so.